An organization that enrolled in Access Transparency before the transparency log (beta) was introduced will find that its older events have no log position, since they were recorded before its log was created. Events served while an organization is not enrolled, before enrollment or in a gap between un-enrolling and re-enrolling, lack one too. Those are the only two cases. For an event that postdates the log's creation and falls in an enrolled period, the Compliance API Activity Feed is not expected to omit `transparency_log_leaf_index`.